**I'm new to this. When a client asks our office for something, can Claude help turn that into a process we can follow in Wealthbox?**

Yes, with the Wealthbox plugin for Claude, which provides advisor workflows for Wealthbox CRM. The skill to look for is `manage-client-service-request`. It takes a client request and converts it into a Wealthbox service process that is tracked and has multiple steps. The process is informed by the complete client relationship, so the request isn't handled in isolation from the rest of that relationship. This skill corresponds to the workflow that the plugin's Claude marketplace listing calls "client service request tracking".